A plain string is what the `system` field ends up as when a template from Anthropic's `anthropics/financial-services` repository is sent to `POST /v1/agents`, but a manifest can supply it in either of two shorthand forms:

```yaml
system: {file: ../../plugins/agent-plugins/<slug>/agents/<slug>.md, append: "..."}
system: {text: "..."}
```

For the first form, the deploy script inlines the file's contents and adds the `append` text. For the second, it passes the text through as the string. Apart from a few such conveniences, the `agent.yaml` manifests keep the real field names of the Claude Managed Agents API.